Noor keeps a notes file that maps what she sees on her phone to what she sees in her terminal, because she assumes Claude Code session titles drift apart between the two. She also noticed a title change on its own after her first message and wondered whether she had opened the wrong session.

Both points come down to how Remote Control handles titles. Remote Control connects claude.ai/code or the Claude app to a Claude Code session on her machine. If she didn't set an explicit name, Claude Code updates the title to reflect her prompt once she sends one, which explains the change.

The notes file is unnecessary too. When she renames a session from claude.ai or the Claude app, Claude Code also updates the local title, so the new name is what she sees in:

```bash
claude --resume
```